**64 and 1,000: I keep seeing both numbers for workflow runs. Do they both kill the run when it hits them?**

Only 1,000 does. Both limits apply within one workflow run in Claude Managed Agents (beta), a run being the execution of a program an agent writes to run many agents.

| Limit | Value | What happens at the limit |
| --- | --- | --- |
| Threads working at once | 64 | The run creates no more threads until one finishes. |
| Agents started over the run's whole life | 1,000 | The server starts no further agent, and the run ends with `thread_limit_error`. |

The first limit makes new work wait, and the second ends the run. The API doesn't guarantee the number 64, so avoid logic that depends on exactly that many threads working.